Significant time savings, together with better work accuracy and workflow efficiency, were reported by 85% of respondents in Banner Health's user surveys. Users rated productivity impact at 8.9 out of 10 and likelihood of recommending at 8.7 out of 10, and the Net Promoter Score came to +64. Anthropic's case study of Banner gives these results for the health system's Claude-based AI platform, BannerWise.